Checking in on a long run, a mathematical physicist wants one answer: what exactly still stands between the proved lemmas and the theorem? The siege skill of the math-proof plugin (`/math-proof:siege`) makes its judge write that down. From round ESC_ROUND on, unless a complete proof or refutation is in hand, the summary has a section headed 'The chain and the missing statement', rewritten every round. Its four parts are Chain, Missing statement, Why it should hold, and Tried so far. The Chain derives the goal, or its negation, step by step from PROVED results cited by ledger number plus exactly one unproved statement. If the material does not yet reduce to a single statement, the judge takes the strongest intermediate claim the main line needs next and says what would remain after it.